If the prompt of an eval case requests one thing and the grading rubric rewards another, a Claude-powered app can follow its instructions and still lose the case. The same problem appears when a reader judges an output correct and the grader marks it wrong. Both situations call for fixing the grader and then re-scoring all variants of the app in place from their saved outputs, not only the latest one. During a stalled `/claude-api hillclimb` run, such failures go in the grader disagreement bucket.